Marta leads engineering for a regional credit union's mobile app, and she wants to run coding agents on a server that her own company operates. She has a Claude Console login but doesn't know how to get started. The product she is looking for is self-hosted Claude Managed Agents, and access to it is granted on request. To ask for it, she contacts her Anthropic account team.

There is a second path if she already belongs to a Claude Console organization that has access, for example one set up by another department. In that case she signs in to the Claude Console at https://platform.claude.com and switches to that organization.